The `daily-production-report` skill in Anthropic's Claude for Manufacturing plugin routes records by their `data-consolidate` mismatch class number, decided from the record's own type and dates and never by recognising a part number. Classes 1, 2, 3, 4, 5 and 8 are exceptions or problems. Class 7, a date-window gap, is a coverage statement in the freshness banner. Class 6, a one-sided record, goes under "Checked, nothing wrong" unless it carries `contradicted_by`. In that case it is an exception, labelled like "one-sided, contradicted by NCR-2026-0141".